**I gave Claude a really complete brief for my QuickDesign video, every parameter I could think of. Isn't the plan summary pointless at that stage?**

The QuickDesign skill says it still has a job to do. Its reasoning is that generation costs tokens and time, and that once a job has started you can't easily change duration, resolution or audio mid-flight. Even when whoever wrote the brief hands over full parameters, the confirmation pass catches the generic settings: duration, resolution, audio on/off and aspect ratio. According to the skill, these are the ones that users are most likely to want to override. That's why the plan summary, the skill's Gate 1, closes by asking whether to proceed or adjust those four settings.